The first annual invoice for a Claude Pro plan that was switched from monthly billing shows the credit for unused monthly time as a separate line item. That credit represents whatever time was left on the monthly subscription when the subscriber changed to annual billing. It is applied automatically, and it has its own line on the invoice where the subscriber can see it.